Quotes from a bicycle shop's repair-estimate chatbot began arriving at a different pace and cost the week its developer replaced `claude-opus-5-5` with `claude-fable-5-2`. The logs show no failed calls, and the prompts are the same as before.

The likely cause is a setting that the code never sent. The `effort` parameter controls how deeply the model thinks. When a Messages API request omits it, Claude Opus 5.5 uses `medium` and Claude Fable 5.2 uses `high`, one level up. The API accepts the request either way, so the shift is visible only in cost, latency and results.

The developer should name an `effort` level in every request instead of inheriting a default. Claude Fable 5.2 supports all five levels. An effort sweep, which runs the shop's own evals at each level and compares the outcomes, should then be repeated on the new model to pick one.